Privacy is the admin permission in a Claude Enterprise custom role that opens the Data and privacy page in organization settings, at either View or Manage. View shows data retention settings, export configuration, sharing settings, geolocation settings, the US-only inference setting, and encryption-key status. Manage adds the ability to edit retention periods, run data exports, change sharing settings, and configure geolocation, US-only inference, and encryption. It applies only to members whose role is "Custom," and it doesn't cover sensitivity labels, which remain available only to Owners and Primary Owners.